No failed run appears anywhere, yet the weekly lineup digest for a comedy club has stopped for good. The developer later learns that a teammate removed the agent behind it.

This matches how scheduled deployments work in Claude Managed Agents (beta, header `managed-agents-2026-04-01`). A scheduled deployment starts an agent's sessions on a cron schedule, and losing the agent gets the deployment archived. The timing depends on how the agent was removed. Archiving the agent archives the deployment in the same operation. Deleting the agent is noticed later: the next scheduled trigger detects the missing agent and then archives the deployment.

Neither path records a deployment run, the record normally written for an attempt to start a session, which explains the clean error history. Archive is terminal, so the digest's deployment cannot be modified. A lifecycle webhook event, listed under Deployment events, reports the archiving.